Picture an orchestrating agent that reasons, delegates to subagents and issues tool calls, running on Claude Opus 4.8 or Claude Opus 5 at `max` or `xhigh` effort. All of that activity needs space, so a small output limit is the wrong fit. A sensible opening figure is 64k tokens, to be adjusted up or down afterward. The Claude API request parameter that holds this figure is `max_tokens`.